**Why replaying history doesn't repeat finished calls**

Replaying past events one by one has a trap: the handler can meet a tool-use event before it meets that call's result, and would approve or execute something already done. The Python reference client for Claude Managed Agents sessions with async tools avoids this by collecting results first. After each connect or reconnect, it scans the entire history and records every call that has a result, and only afterward begins handling events.

```python
if event.type in ("agent.tool_use", "agent.mcp_tool_use", "agent.custom_tool_use") and event.id not in closed:
    ...  # confirm or run the call
```

The set that the scan fills is `closed`.